The Usage and Cost Analytics API (beta) reports usage and cost for both Claude Console (Claude Platform) organizations and Claude Enterprise (claude.ai) organizations. The credential depends on the product. A Claude Console organization calls it with an Admin API key (`sk-ant-admin01-...`) or another Admin API credential. A Claude Enterprise organization calls it with an Analytics API key.